**How long `$.state` lasts in a Claude Code mod**

`$.state` holds a Claude Code mod's values for the length of a session. A value in it lasts until the session ends or the user runs `/clear`, `/resume`, or `/branch`. It survives a reload of the mod's module, which a module-level variable doesn't. That makes `$.state` the place for values that a drawing, such as a pane, depends on and that should still be there after a reload. Anything the user expects to find in a later session goes in `$.store` instead.